After a round of safety fixes, a developer at a pet supply store sees every one of his refusal tests pass. Then support forwards complaints: the assistant is turning away ordinary shoppers too. His tests only checked that it said no, so they could never have shown this.

The second rule for adversarial evals in the commerce-trust-safety skill addresses the gap. The skill belongs to the commerce-builder Claude Code plugin in the `anthropics/commerce-agents` repository, and the rule reads: "Every refusal case has a should-serve counterpart in the same niche, so a suite catches over-refusal too". A should-serve case is a request the agent ought to fulfil, and over-refusal is declining such a request.

For each case where his agent must refuse, he adds a legitimate request from the same niche that it must serve. The skill points to the commerce-evals skill for this.